The algorithmic-art skill in the anthropics/skills GitHub repository states its principle on originality directly: "Every artwork should have unique parameters and algorithm!" Although Claude starts each piece from the shared template `templates/viewer.html`, the template's fixed parts are there to provide a consistent user experience. Everything outside those fixed parts is meant to express the unique vision of the particular artwork.